**A coding agent that spends its time waiting**

A mobile game studio uses Claude Opus 5.6 through the Claude API to fix bugs. Timing logs show that most of each task goes to builds and test runs.

Claude Opus 5.6 can spend a long time on tests, builds, and scripts. The suggested pattern is a reminder, beginning "One of your commands was slow. From now on, make slow commands finish sooner.", delivered as a system message inside the conversation. The studio's application handles the timing:

- Send the reminder whenever a command runs longer than 15 seconds.
- Send it at most once per minute.
- Keep every reminder in the conversation history after sending it.

If two 20-second builds finish within the same minute, for example, only the first one triggers a reminder.